Before a team adopts an open-source package, their dependency review bot reads its README and issue threads. The bot uses the Messages API with Claude Fable 5.1 and already appends `role: "system"` messages mid-conversation for team policy. A developer proposes delivering the fetched README the same way, to keep one code path.

The two kinds of text need separate channels. A mid-conversation system message carries operator-level authority, which suits a policy such as "flag unmaintained packages" and does not suit text written by unknown authors. Outside data, whether tool output, retrieved documents or web pages, stays in `tool_result` blocks, which hold what a tool returned. A policy message may directly follow the `user` turn containing those blocks. Keeping the data in the right block is only part of the job: Anthropic's guidance "Mitigate jailbreaks and prompt injections" still applies.